**My config for Claude on Amazon Bedrock (bedrock-runtime) has `server-side-fallback-2026-06-01` in it, copied from a Claude API project. I thought that one enabled fallback credit everywhere?**

Not everywhere. It counts on the Claude API, but neither it nor `server-side-fallback-2026-07-01` is a listed option on your platform. For fallback credit, the Messages API beta whose token makes a post-refusal retry on another model cheaper, Amazon Bedrock (bedrock-runtime) requires `fallback-credit-2026-07-01` or `fallback-credit-2026-06-01`. Amazon Bedrock and Claude Models on Google Cloud (Google managed) have the identical two-header rule. Switch to `fallback-credit-2026-07-01` and send it on the original request as well as the retry. On these three platforms the token is bound to your caller identity, since there are no workspaces.